A vice president on a deal team gets a refreshed deck back an hour before printing. She needs to know what was changed, what is still open, and whether any slide now looks broken.

The deck-refresh skill, part of the pitch-agent plugin in Anthropic's anthropics/financial-services repository, tells Claude to report what actually happened after the last edit: how many values changed across how many slides, the list of changes, and the flagged items it left unchanged. The skill's example:

```
Updated 11 values across 8 slides.

Changed:
  [the list from Phase 3, now past-tense]

Still flagged — did NOT change:
  Slide 3 — "+15% YoY" (derived; confirm separately)
  Slide 7 — "12% market share"
```

Claude is also told to run standard visual verification checks on every edited slide. A number that got longer, such as `$485M` becoming `$1,205M`, might overflow its text box or push a table column width, and Claude should catch that before she does.